Effort, as a parameter on the Claude Platform, determines the amount of thinking, tool calling and self-verification that a model puts into a request. The Messages API default is not shared across models: Claude Opus 5.5 defaults to `medium`, while Claude Sonnet 5.5 defaults to `high`. Choosing a lower level usually reduces the cost of each task and often makes it faster. The accuracy you give up has no fixed size, because it depends on both the model and the task.